Letting a Claude Managed Agents session reach one more host does not require a fresh sandbox in the NVIDIA OpenShell demo of anthropics/claude-quickstarts, because network rules stay editable after creation, on running and stopped sandboxes alike. To give `/usr/bin/curl` access to example.com on port 443, you name a rule, the binary and the endpoint. The demo lives in `managed-agents/self-hosted-sandboxes/openshell`, and the command that adds or removes such a rule is `openshell policy update`, with `$sandbox` as the sandbox name:

```sh
# add
openshell policy update "$sandbox" --rule-name example --binary /usr/bin/curl --add-endpoint example.com:443:read-only:rest:enforce
# remove
openshell policy update "$sandbox" --remove-rule example
```